An engineering lead has connected Claude Code to a few outside services on her laptop, but her five teammates have none of those connections. The MCP (Model Context Protocol) reference in the claude-automation-recommender skill, part of the Claude Code Setup plugin in anthropics/claude-plugins-official, lists three ways to connect MCP servers, each with a different reach. A project config, `.mcp.json`, is available only in that directory. A global config, `~/.claude.json`, is available across all projects. A checked-in `.mcp.json` is available to the entire team, and this is the method the reference recommends. For the lead, the fix is to put the server configuration in `.mcp.json` and check that file into git, so the whole team gets the same MCP servers.